**Q: Which Claude API requests get blocked in Claude Code cloud sessions when the credential comes from a different organization?**

The block starts the week of December 14, 2026, and applies to Anthropic-hosted Claude Code cloud sessions with **None** or **Limited** network access. Blocked calls include:

- Messages requests
- Files requests
- Managed Agents requests
- Scheduled task triggers

From January 13, 2027 UTC, blocked calls also include Admin, Analytics, and Compliance API requests.

These are calls that your code makes with another organization's credential. Claude Console API keys fall in that category, including your own, because cloud sessions run in your claude.ai organization.